**Briefing: where the estate-and-tax-brief skill pauses for the advisor**

Anthropic's Claude for Financial Advisors plugin includes the estate-and-tax-brief skill, which compares a household's estate plan with its accounts. The skill's premise is that estate plans quietly fail in the gap between "what the documents say" and "what the accounts show", often without anyone noticing until it is too late to fix. Its instructions mark when Claude stops for the advisor and when it proceeds.

The first stop concerns identity. The household name is the single required input, and if it is missing Claude is to request it before anything else. The household must be confirmed before any data is pulled. When several households match the name, Claude lists the candidates and asks which one is intended; a name match alone is never sufficient grounds to continue.

Starting the data pull needs no permission. After confirmation the skill tells Claude not to ask "should I start?" but to narrate and go. Claude first explains what it is about to gather and why, so that a slow pull isn't mistaken for a silent hang, and then draws on all connected sources in parallel. One slow or absent source then weakens only its own part of the brief.

Two approval gates come later: the CRM writes in Step 8 and any format conversion at the end. The CRM write is the only write the skill makes. It is optional, and it turns flags the advisor has approved into tracked follow-up tasks.

Some actions are excluded altogether. The skill says it never retitles an account, changes a beneficiary, drafts trust language or gives legal advice.